Marek's team runs a design-review tool, and their gateway forwards an old path to a new one with a redirect. He plans to reuse the old path as the place where Claude registers a customer's trusted issuer.

That plan breaks express admin setup for Enterprise Managed Auth (Claude Team and Enterprise plans), because Claude sends the issuer once and doesn't follow redirects. The issuer is the party that signs the identity assertions his authorization server accepts. The URL he returns as `ema_setup_endpoint` in the token response must answer the `PUT` directly:

```http
PUT /ema/trusted-issuer HTTP/1.1
Host: auth.example.com
Authorization: Bearer setup-access-token
Content-Type: application/json

{"ema_issuer": "https://identity.anthropic.com/issuers/<issuer-id>"}

HTTP/1.1 200 OK
Content-Type: application/json

{"aud_tenant": "your-tenant-id"}
```

On success, the endpoint stores `ema_issuer` as the workspace's only trusted issuer, turns on Enterprise Managed Auth, and returns the tenant ID as `aud_tenant` if the product uses one.